Streaming Cowork or Claude Code activity to a collector and storage that the organization runs is the OpenTelemetry route, offered as Cowork's OpenTelemetry logging and as Claude Code monitoring. Those options are available for these two products. Pulling transcripts over HTTPS from Anthropic-hosted infrastructure is the other route, open to Claude Enterprise organizations. When the goal is session content, Anthropic's recommendation is the second one: the Compliance API.